Checking return codes is the advised defense when a method in Zoom's Meeting SDK for Linux takes different arguments after an update. The illustration is `subscribe`, which accepted `user_id` alone and later accepts both `user_id` and `type`, written as `subscribe(user_id, type)`. The Zoom plugin for Claude, kept in anthropics/knowledge-work-plugins, files this case under "Method signature change" in the table of common breaking changes in its Linux scenarios guide.